Upfront task descriptions suit Claude Opus 4.8 because the model is more autonomous than prior models. A description that is clear, accurate, and well specified from the start can help maximize autonomy and intelligence while keeping extra token usage after user turns low. The opposite pattern, an ambiguous or underspecified prompt filled in progressively over multiple user turns, tends to reduce token efficiency and sometimes reduces performance too.